**Outdated training data and hallucinated APIs: one plugin's answer**

AI coding assistants commonly suffer from two linked weaknesses, according to the README of an Upstash-maintained plugin in Anthropic's claude-plugins-official repository: their training data goes out of date, and they hallucinate APIs, meaning they invent them. The approach that README describes is to stop relying on stale knowledge and to pull up-to-date documentation and code examples straight from source repositories. The service that does this retrieval, and the Claude Code plugin that connects to it, is called Context7.